etoro Edge is a pro-grade, customisable desktop workspace for active traders. It brings market monitoring, research, trading, and portfolio management together in one place. According to etoro, AI wrote all of Edge's code, with engineers overseeing every change, and a platform like Edge would once have taken more than a year to build. Anthropic's case study headlines the figure as 100% of Edge's code written by AI.